**Full curl for creating an external key via Google Cloud (Anthropic managed), please.**

Here is the beta Create External Key request, which creates a CMEK config for your organization. It authenticates with a gcloud access token, and this sample body describes an AWS KMS key:

```bash
curl https://claude.googleapis.com/v1/projects/$ANTHROPIC_GOOGLE_CLOUD_PROJECT/locations/global/claudeOrganization/invoke/v1/organizations/external_keys \
    -H 'Content-Type: application/json' \
    -H 'anthropic-version: 2026-10-21' \
    -H "Authorization: Bearer $(gcloud auth application-default print-access-token)" \
    -d '{
          "provider_config": {
            "kms_arn": "arn:aws:kms:us-east-1:111122223333:key/abcd1234-5678-90ab-cdef-000011112222",
            "type": "aws"
          },
          "user_profile_id": "uprof_01SDCCSbTxrXDpWc1phhtcfK"
        }'
```

Set `$ANTHROPIC_GOOGLE_CLOUD_PROJECT` before running it. The `user_profile_id` binds the key permanently to a user profile, which represents one of your customers, and the key can then only be attached to a Workspace that has that same profile.